To keep a few tools off limits in every session his server launches, Kofi, a platform engineer, put his usual restriction flag directly after `claude` and ahead of the subcommand. Claude Code now won't start at all.

He wrote `--disallowed-tools` before the `remote-control` verb. A global `claude` flag in that position never reaches the sessions that Claude Code's Remote Control starts. For flags that would restrict or configure those sessions, such as `--settings`, `--setting-sources`, `--permission-mode`, `--disallowed-tools`, or `--mcp-config`, Claude Code refuses to start rather than drop the flag. The error names the flag and says it "is not carried over to the sessions Remote Control starts".

Kofi removes the flag from before the verb, then runs `claude remote-control --help` to see which options Remote Control itself accepts after the verb.